When pay periods do not line up with month-end, salary is accrued by crediting accrued payroll and debiting salary expense by department. Three related compensation costs follow the same shape. Accrued bonus is credited against bonus expense, also by department; accrued benefits is credited against benefits expense; and accrued payroll taxes is credited against payroll tax expense. These are the four typical payroll accrual entries in `journal-entry-prep`, a skill of Anthropic's Finance & Accounting plugin.